"Debug why my etl_pipeline DAG failed last night", "Trace where the orders_fact table gets its data from" and "Profile the customers table and check data quality" are sample requests for Claude about Airflow pipelines (DAGs) and tables. They are suggested together with prompts to write a DAG that loads CSV files from S3 into Snowflake daily, to migrate Airflow 2 DAGs to Airflow 3, and to set up a new Astro project and deploy it locally. All six come from the marketplace listing of the Astronomer Data Agents plugin.